**Generating ETL scripts, connectors and webhook handlers from Claude Code**

A developer working in Claude Code who needs a webhook handler, a REST connector, a GraphQL connector or an ETL script (ETL stands for extract, transform, load) can have it generated through a plugin in the Claude marketplace. The tool being driven is `etlgen`, a command-line client. The plugin that drives it comes from Fibtec Limited and is called ETL Integrator.